**I run the Claude SDK tool runner with stop sequences, a forced tool choice and a task budget. Must I strip those before asking it to compact?**

Not the output controls. On an on-demand compaction request (beta `compact-2026-09-04`), where Claude returns a summary block, the API rejects `stop_sequences`, `output_config.format`, and a `tool_choice` of type `any` or `tool`. The runner drops these for that one request and restores them on the requests that follow. If one of them still triggers a 400 on the compaction request, move to the latest version of your SDK.

The task budget needs your attention, because the runner passes it along without changes. Don't set `output_config.task_budget.remaining` (`outputConfig.taskBudget.remaining` in Java and PHP, `OutputConfig.TaskBudget.Remaining` in C# and Go). With that field set, the compaction request fails with a 400.